**I'm the IT admin and was handed "get Claude Code HIPAA-ready." Is that all mine, or do other people have to do parts of it?**

The work is split across three roles in a Claude Enterprise organization:

- **Primary Owner:** applies the HIPAA configuration itself.
- **IT or security administrator:** prepares developers' computers.
- **Owner:** turns on cloud features.

Your share is the computers, and Anthropic recommends finishing that preparation before the configuration is applied, so agree on timing with the Primary Owner. The Owner's step matters for coverage: the Business Associate Agreement (BAA) covers Claude Code cloud sessions, cloud scheduled tasks, and Remote Control only after the unified HIPAA configuration is applied and an Owner has the feature turned on.